The recorded start time of the daily 15-day re-read governs when stored activity IDs can be removed. A SIEM (security information and event management) integration reading Security posture activities from the Compliance API Activity Feed records this time for each daily re-read that completes. It deletes a stored `id` only if that `id` was stored more than 16 days before the latest recorded start.